Two commerce-builder commands, `/add-commerce-flow` and `/author-commerce-evals`, depend on choices made when an agent was first scaffolded, so those choices need a lasting home that is kept current as decisions change. After the user says yes to the plan, Claude is told to save it in the project's `CLAUDE.md`, along with `domain_search_notes` and `domain_rules`, one subsection per agent if both roles exist. Authentication is described by its mechanism and the origin of the principal; credentials stay out. `/scaffold-commerce-agent` in `anthropics/commerce-agents` names this heading `## Commerce agent decision record`.